Maintainers who never plan to make their Model Context Protocol (MCP) SDK feature complete can still hold the middle support tier indefinitely, provided they publish a transparent roadmap explaining where the SDK is headed and why it is not feature complete. Otherwise, the published roadmap has to show intent to reach Tier 1, the fully supported tier. This is the roadmap requirement for Tier 2 in SEP-1730 (created 2025-10-29), now preserved as a historical record of the accepted design.